Two colleagues at a language-learning app disagree. One feels that Claude's grammar exercises improved after last week's rewrite of its instructions, and the other thinks they got worse. Both are going on impressions, and both have looked for a ready-made command that would settle the matter.

The instructions are an Agent Skill, a `SKILL.md` file that Claude reads when it becomes relevant. For measuring a Skill's effectiveness, evaluations are the source of truth: test scenarios that pair a task with statements of expected behavior. No ready-made command exists, because there is currently no built-in way to run Skill evaluations. Developers can create their own evaluation system.

For this team, that means building something that gives Claude each exercise-writing task with the Skill loaded, checks the output against the expected behavior, and compares the results with Claude's baseline performance without the Skill.